"The expanding toolkit" was billed as doing three things at Code w/ Claude 2026. First, it would walk through capabilities that had moved into the model, such as reliable tool use, context management, writing and running code, and computer use. Second, it would show what changed between model generations. Third, it would demonstrate how those capabilities compose, or combine, into "agents that finish work instead of just starting it."